The playground skill's diff review template in anthropics/claude-plugins-official calls for supporting both light and dark modes in its diff viewer. For each mode it sets the body background and text color, and the background and border of file cards, the elements with the `.file-card` class:

```css
/* Light mode */
body { background: #f6f8fa; color: #1f2328; }
.file-card { background: #ffffff; border: 1px solid #d0d7de; }

/* Dark mode */
body { background: #0d1117; color: #c9d1d9; }
.file-card { background: #161b22; border: 1px solid #30363d; }
```